After an hour of discussing a schema redesign with Claude Code, Ingrid wants a helper to draft the migration on the side. She doesn't want to explain the whole discussion again to a worker that starts from nothing.

A forked subagent solves this. It is a subagent (a delegated worker) that inherits the full conversation context instead of starting fresh. Ingrid starts one with `/subtask`. Claude also spawns one itself where fork mode is on.

The similar-sounding `/fork` does something else: it copies the whole session into a new background session that runs alongside the original. One exception changes both commands. When agent view, the screen for managing background sessions, is turned off, `/fork` is the forked-subagent command and `/subtask` isn't available. Forking is a way to spawn a subagent, not a separate surface.